For most coding and knowledge work in Claude, Anthropic advises beginning on one model and then shifting up or down according to the job's scope, its complexity, and the weight the user gives to cost and speed. That recommended first choice is Claude Opus. Subscribers on Pro, Max, Ultra and Team plans already have Opus as their default, although certain other plans and some organizations begin with Sonnet.